**`sandbox.enabled` with `sandbox.failIfUnavailable` in a Claude Code policy**

`sandbox.enabled` and `sandbox.failIfUnavailable`, both set to `true` in a Claude Code managed policy, make Claude Code exit at startup where Bash sandboxing can't run. That happens on native Windows, and on Linux or WSL2 computers that lack either the `bubblewrap` or the `socat` package. Prepare the computers before deploying the policy.

```json
{
  "sandbox": {
    "enabled": true,
    "failIfUnavailable": true
  }
}
```